**Turning off images and PDFs by URL: place, role and reach**

"Turn off images and PDFs by URL" is a setting in the Claude Console, even when the application you care about runs on a self-hosted Claude Managed Agents server. An organization admin changes it, and must do so in the organization that owns the server's Developer API key. Its reach is organization-wide: every application in that organization is affected, not the self-hosted server alone.